**The `owner_user_id` filter and departed members**

`owner_user_id` is a filter in the Claude Enterprise Plugins API that finds a member's plugins, and it keeps working after the member is removed from the organization. Removal does not take the plugins away: they stay in the inventory under the member's `user_id`. A departed member's content can therefore be reviewed and removed. The plugins can stay even after the member's account is deleted, so account deletion should not be relied on to clear them.